**Worked example: converting one I420 pixel to Windows BGR**

The Zoom Video SDK for Windows delivers raw video as I420 frames, with a full-resolution Y (luminance) plane and quarter-resolution U and V (chrominance) planes. The partner-built Zoom plugin in anthropics/knowledge-work-plugins converts these frames for real-time display with `ConvertYUV420ToRGB(YUVRawDataI420* data, unsigned char* rgbBuffer)`. The steps below trace its arithmetic for pixel (x = 101, y = 51) of a 1280×720 frame, using illustrative sample values.

**Locate the samples.** The Y index is `y * width + x`, so 51 × 1280 + 101 = 65,381. U and V share the index `(y / 2) * (width / 2) + (x / 2)`, which with integer division gives 25 × 640 + 50 = 16,050. The buffers are `char*`, and each value is cast to `unsigned char` before use. Suppose the samples are Y = 150, U = 90 and V = 180.

**Apply ITU-R BT.601.** The offsets are C = Y − 16 = 134, D = U − 128 = −38 and E = V − 128 = 52.

- R = (298C + 409E + 128) >> 8 = 61,328 >> 8 = 239
- G = (298C − 100D − 208E + 128) >> 8 = 33,044 >> 8 = 129
- B = (298C + 516D + 128) >> 8 = 20,452 >> 8 = 79

Each result is clamped to [0, 255]. All three are already in range here.

**Store the pixel.** Output uses three bytes per pixel in BGR order, the Windows format, starting at `yIndex * 3`. That offset is 196,143, so blue (79) goes to byte 196,143, green (129) to 196,144 and red (239) to 196,145.